Strict tools change how a `max_tokens` stop is handled in the Claude Messages API. When the token limit interrupts a tool call, the response can leave that call out, so no partial `tool_use` block shows that one was under way. Retry with a higher limit after any such stop. A Python SDK version, for requests that don't enable Resumable Messages (beta), tests only the stop reason:

```python
if response.stop_reason == "max_tokens":
    response = client.messages.create(
        model="claude-opus-5-6",
        max_tokens=4096,
        messages=messages,
        tools=tools,
    )
```